Darko Georgiou reviews tools for a small game studio. A colleague asked to install a Claude Code plugin, and the `/plugin` details pane showed that it had hooks and servers without saying what they would execute. Darko wanted to see the actual commands.

They are in the plugin's source. In the details pane, below the install options, he can select **Open homepage** or **View on GitHub**. If neither appears, he can open the marketplace repository shown by `claude plugin marketplace list` and find the plugin's directory there. Three places in that directory need reading:

- `hooks/hooks.json` holds the command each hook runs.
- `.mcp.json` holds each server's command or URL.
- `bin/` should be read file by file, every one of them, because Claude Code adds an enabled plugin's `bin/` directory to the `PATH` of the Bash tool's shell.